**Are message threads compatible with client-side refusal fallback?**

*I'd like to keep passing `thread` on my Claude API calls and still have the SDK retry refusals on another model.*

The two don't combine on continue requests. To retry a refusal, the client-side fallback middleware (beta) changes `model` and keeps `thread` as you sent it. A message thread keeps one model, so when a request that continues a thread is refused, its retry on the fallback model fails with `thread_fingerprint_mismatch`.

Send requests without `thread` on any client that has the middleware registered. Watch the SDK tool runner as well: it uses a thread by default, so it can produce the same error even when your own code never passes one. Turn off the thread in the tool runner.